**Is the Supersql app Mac-only and limited to Postgres?**

No. The `supersql-app` skill in the Supersql plugin for Claude describes the app as a SQL client and database client for Mac, iPhone and iPad. It handles Postgres, SQLite, DuckDB and data files. In the app, a folder opens as a project, and the data files inside that folder appear as tables. The Mac does matter for one thing: the plugin's Claude marketplace listing says that Claude needs the Supersql app on your Mac to reach your own databases.